A family office investor notices that a logistics company reports healthy profits while its bank balance keeps shrinking. She wants to see where the money went.

The datapack-builder skill, found in the Investment Banking plugin of Anthropic's financial-services GitHub repository, gives this question its own place in the Excel workbooks it has Claude build. Tab 4, Cash Flow Statement, analyzes cash generation and use. It contains operating cash flow, with the indirect method preferred; that method starts from net income and adjusts it to arrive at operating cash. Investing cash flow covers capex (capital expenditures), acquisitions and asset sales. Financing cash flow covers debt issuance and repayment, equity and dividends. The tab also shows the net change in cash and the beginning and ending cash balances. The investor can therefore check whether operations, investment spending or payments to lenders and shareholders explain the decline.